`my-plugin/.claude-plugin/plugin.json` is the manifest, the JSON file that names a Claude Code plugin, and creating it is part of the first step in converting a project's `.claude/` setup into a plugin. From the project root, make the plugin directory and its `.claude-plugin/` folder next to `.claude/`:

```bash
mkdir -p my-plugin/.claude-plugin
```

Then write the manifest into that folder, for example:

```json
{
  "name": "my-plugin",
  "description": "Migrated from standalone configuration",
  "version": "1.0.0"
}
```